After a laptop swap, the sole developer of a beekeeping logbook app no longer has the note listing which runtime setups she made for her hive-report agent. One ID beginning with `env_` survives in an old config file, and she wants to check what it is.

Both lookups exist in the Anthropic Java SDK for Claude Managed Agents (beta), where these setups are called environments. `client.beta().environments().list()` lists them, which replaces the lost note. `client.beta().environments().retrieve(...)` fetches one specific environment by its ID, which suits the value from the config file.

```java
var client = AnthropicOkHttpClient.fromEnv();

// All environments
var environments = client.beta().environments().list();

// One environment, by ID
var env = client.beta().environments().retrieve(environment.id());
```

In her case, the argument to `retrieve` is the `env_...` ID that she recovered. The `list` call needs no argument in this form.